Before wiring anything to a real chat service, Mei wants to check both directions of her bridge using only a shell. The `webhook.ts` example for Claude Code channels is built for this. A channel is an MCP server that pushes events into a Claude Code session; the feature is in research preview, and Team and Enterprise organizations must explicitly enable it.

The TypeScript server listens on port 8788. `GET /events` holds an SSE stream open so curl can watch outbound replies and permission prompts live. `POST` is the inbound path, gated on the `X-Sender` header: the local walkthrough trusts only `dev` and returns 403 for other senders, whereas a real bridge would check the platform's user ID. Mei uses one terminal per command:

```bash
claude --dangerously-load-development-channels server:webhook
curl -N localhost:8788/events
curl -d "list the files in this directory" -H "X-Sender: dev" localhost:8788
```